**How long a self-timed loop lasts in Claude Code, and how to stop it**

Thirty days after it starts, a Claude Code loop whose waits are picked by Claude expires. You don't have to wait for that date. The loop is an entry in the scheduled task list, so asking Claude to show your tasks reveals it, and asking Claude to cancel it ends it. Both points apply to a dynamically scheduled `/loop`, the form you get by omitting the interval.